**Five Zoom Rivet failures and where they are catalogued**

A developer working with the Zoom Rivet SDK may find that webhooks never arrive at handlers, that the OAuth install or callback step fails, that several modules conflict at runtime, that API-only mode behaves unexpectedly, or that a sample copied exactly still breaks. Each of these five problems has its own entry, made of a symptom and a list of checks, in "Rivet Common Issues". That guide ships with the `rivet-sdk` skill of the partner-built Zoom plugin in the `anthropics/knowledge-work-plugins` repository on GitHub.